**Q: My MCP server was fine this morning. Now when I hit Reconnect in Claude Code it says it's blocked, and I never even restarted. How?**

The server became blocked by your organization's policy while your session was running. Claude Code doesn't evaluate servers only before first loading them. It repeats its allowlist and denylist checks when you select **Reconnect** or turn a disabled server back on in `/mcp`. If the server is blocked by then, either action produces:

```
MCP server <name> is blocked by enterprise managed policy
```

Had the block been in place when Claude Code started, you would have seen no message, and the server would have been missing from `/mcp`.